Anthropic's client SDKs (software development kits) and the ant CLI (command-line interface) changed license with the new major versions released alongside API version 2026-10-21. The license moved from MIT to Apache 2.0. Anthropic's changelog lists this as a change that comes with the releases whichever API version is sent, so Ruby SDK 2.0.0, PHP SDK 1.0.0 and the other new majors are under Apache 2.0 in every case.